An old trivia chatbot builds one long prompt string, gluing each turn together with two speaker markers imported from the SDK. Its maintainer upgrades the `anthropic` Python SDK from 0.x to 1.x, sees the import break, and searches the package for the markers' new names.

There are none to find. The constants `anthropic.HUMAN_PROMPT` and `anthropic.AI_PROMPT` were removed in 1.x without a replacement name, which sets them apart from the removed names that have a direct successor.

```python
# 0.x only: both names are gone in 1.x
from anthropic import HUMAN_PROMPT, AI_PROMPT
```

The maintainer should also check which model the bot pins. Code still on Text Completions usually names a retired model such as `claude-2.x` or `claude-instant-*`, which returns a 404 on any SDK version. A model that is still served can stay; otherwise switching to `claude-opus-5-6` gets the code running.